A platform engineer at a hospital system buys most services through Google's cloud and has pointed Claude Code at Google Vertex. Claude Fable 5 responds, and he asks whether the hospital's Business Associate Agreement (BAA) with Anthropic follows the team there. It doesn't, because Anthropic's BAA doesn't apply to services purchased through a third-party cloud provider. Claude Code through a third-party (3P) API, which in this case means Google Vertex only, with standard retention can access Covered Models, the models like Claude Fable 5 that require 30-day data retention. That configuration is not an Eligible Service, the term for a setup covered under Anthropic's BAA. For questions about what coverage applies on such a platform, he should contact both his cloud provider and his Anthropic account team.